**Q: Is "agentic coding" just a new name for AI autocomplete?**

No. Anthropic's article "What are the key benefits of transitioning to agentic coding for software development?" treats AI-assisted coding and agentic coding as different things. Traditional AI tools, in its account, complete syntax and answer documentation questions. Agentic systems such as Claude Code execute entire development tasks autonomously: they navigate the codebase, understand its dependencies, modify multiple files, and verify that their changes work correctly. The article sums up the contrast by saying that autocomplete reduces keystrokes and chat assistants explain concepts, while agentic systems actually implement features. Anthropic describes the move from one to the other as a fundamental change in how a developer works with code.